A wrapper script that launches Claude Code for the TypeScript Agent SDK should leave stdin untouched. If the first stdin line is not the expected `initialize` control request, Claude Code v2.1.317 or later refuses to start and the result's `startup_failure_reason` field reads `initialize_not_first`. Startup is also refused when the settings that the SDK sent over stdin can't be used, for example after setting `settingsDelivery` to `'initialize'` while also putting `--settings` in `extraArgs`. Agent SDK v0.3.345 or later reports that as `initialize_fields_not_delivered`.